An engineer at a market research firm sees his Claude API agent's context balloon and starts trimming the task prompt, assuming his wording is to blame. Measured numbers point elsewhere. In the baseline run of the Claude Cookbook's context engineering notebook (March 20, 2026), which used no context management, the final context of 335,279 tokens broke down approximately as follows:

- File-read tool results: about 322,946 tokens in 8 blocks, 96.3%
- Tool-call records: about 1.9%
- Agent reasoning text: about 1.7%
- User and task prompts: about 0.1%

If his agent has a similar profile, shortening the prompt touches a tiny share of the window. The feature aimed at the large share is tool-result clearing, which has first-party support in the Claude API. It drops old results that can be fetched again while keeping the record that each call happened.